Anthropic's campaign-plan skill, part of its marketing plugin, lists five success metrics for a lead generation campaign. Total leads is the volume of new contacts. Marketing qualified leads, or MQLs, are leads meeting a quality threshold. Cost per lead, or CPL, shows efficiency of spend. The lead-to-MQL conversion rate indicates the quality of the leads generated, and pipeline influenced captures the revenue opportunity created.